**My Zoom Video SDK page dies with "WebVideoSDK is not defined". What's going on?**

That error, like "ZoomVideo is not defined", has two listed causes in the Zoom plugin's Video SDK for Web reference (anthropics/knowledge-work-plugins): an ad blocker blocking the `source.zoom.us` CDN, or an ES module loading before the SDK script. For blocking, allowlist `source.zoom.us`, or use a permitted mirror or self-hosted fallback if you can keep versions in sync. For ES modules, wait with a `waitForSDK()` function:

```javascript
function waitForSDK(timeout = 10000) {
  return new Promise((resolve, reject) => {
    if (typeof WebVideoSDK !== 'undefined') {
      resolve();
      return;
    }
    const start = Date.now();
    const check = setInterval(() => {
      if (typeof WebVideoSDK !== 'undefined') {
        clearInterval(check);
        resolve();
      } else if (Date.now() - start > timeout) {
        clearInterval(check);
        reject(new Error('SDK failed to load'));
      }
    }, 100);
  });
}

await waitForSDK();
const ZoomVideo = WebVideoSDK.default;
```